# Troubleshooting: the `/clear` test fails at `toBeDefined`

**Symptom.** A Claude Code mod keeps a count in `$.state` and saves it in `$.store`. Its TypeScript test for restoring the count after `/clear` fails at the last line when run with `claude plugin test`.

```typescript
import { expect, test } from 'claude-code/testing'

const PANE = {
  plugin: 'hello-tabs',
  component: 'Pane',
  requestId: 'hello-tabs',
  viewport: { columns: 100, rows: 30 },
  props: {
    title: 'Hello tabs',
    isFocused: true,
    bodyColumns: 60,
    placement: 'inline',
    scroll: { offset: 0, bodyRows: 10 },
    view: {},
  },
} as const

test('the saved count comes back after /clear', async ($, on) => {
  on('store.get', () => ({ value: 7 }))
  on('classic.SessionStart', () => ({}))

  await $.classic.SessionStart({ source: 'clear' })

  const ui = await $.ui.mount({ ...PANE, surface: 'terminal' })
  await ui.press({ key: 'tab-two' })
  expect(await ui.find({ type: 'Text', text: 'Count: 7' })).toBeDefined()
})
```

**What the test simulates.** Every test begins with all `$.state` values at their defaults, the same condition `/clear` produces. The test therefore does not fire `session.start`. It fires `classic.SessionStart` with `source: 'clear'`, the event that follows `/clear`, and then examines the drawing. The first `on` call makes the store answer with `7`, and the second answers the event once the mod's hook passes it on with `next(e)`.

**Cause.** A module with no `classic.SessionStart` hook never moves the stored number into `$.state`. The pane shows the default, `Count: 0`. No `Text` element reads `Count: 7`, so `find` returns `undefined` and the assertion fails.

**Fix.** Give the module a `classic.SessionStart` hook that copies the stored value into `$.state` before the pane draws.

**Also check.** The object passed to `$.ui.mount` should mirror what Claude Code gives the `ui.render` hook: `plugin`, `component`, `requestId`, `viewport`, `surface`, and `props`. Compare `props` with the type declarations, which list the props for each render site.